Marcus gives his data-cleaning agent a token allowance for the whole session. He has just listed a substitute model for policy declines and asks whether the allowance follows the request to that model.

It does under one condition. In the beta Claude Messages API, `task_budget` inside `output_config` tracks a token budget across contexts. With the `server-side-fallback-2026-07-01` beta header, a `fallbacks` entry that leaves out `task_budget` uses the request's `task_budget` when the fallback model accepts a task budget of that size. The attempt runs without a task budget if the request sets none, if the fallback model doesn't accept it, or if the entry sets `task_budget` to `null`.

To drop the budget on purpose for the fallback attempt only, Marcus writes:

```json
{
  "output_config": {"task_budget": {"type": "tokens", "total": 200000}},
  "fallbacks": [
    {"model": "SUBSTITUTE_MODEL", "output_config": {"task_budget": null}}
  ]
}
```